**Q: What scale does the clinical-trial-protocol skill use to rate how bad a side effect is?**

CTCAE v5.0, the Common Terminology Criteria for Adverse Events. The skill in Anthropic's healthcare plugin (anthropics/healthcare) grades the severity of each adverse event (AE) from 1 to 5, with ADL meaning activities of daily living:

- Grade 1, mild: asymptomatic or mild, no intervention.
- Grade 2, moderate: minimal intervention indicated, limiting instrumental ADL.
- Grade 3, severe: medically significant, hospitalization or disabling, limiting self-care ADL.
- Grade 4, life-threatening: urgent intervention indicated.
- Grade 5: death related to the AE.

For Grades 1 through 4, Claude adds two or three examples to the protocol text.